Leo spent twenty minutes searching package registries for something he could install to save his agent's conversations in Redis. A colleague had told him Anthropic provides such a thing, yet no search turned it up.

The colleague meant the Claude Agent SDK's reference session store adapters, which mirror session transcripts to S3, Redis, or Postgres. They are not published as packages. They are example code, found under `examples/session-stores/` in the `anthropics/claude-agent-sdk-typescript` repository and `examples/session_stores/` in `anthropics/claude-agent-sdk-python`.

Using one takes three steps. Leo copies the adapter for the storage type closest to his backend into his project, installs his backend's client, and adapts the code. For his Python service that means copying `redis_session_store.py`. In TypeScript, a copied adapter is imported by local path, as with the S3 one:

```typescript
import { S3SessionStore } from "./S3SessionStore"; // copied from examples/session-stores/s3
```